The `k12-lesson-plan-creation` skill, published in anthropics/k12-teacher-skills, requires a lesson's Materials list and the lesson itself to match both ways. Each listed item is used somewhere in the lesson. Every item that any part of the lesson sends students to, phases and extensions alike, appears in Materials. Anything students read is either printed in the lesson package or named by its exact title.